**Pre-release checklist: a desktop agent that still runs on beta models**

Use this list before shipping an application that calls Claude's computer use tool (screenshot, mouse and keyboard control) with Claude Opus 4.6, Claude Opus 4.5, Claude Sonnet 4.6 or Claude Haiku 4.5. Computer use is in beta on all four.

- [ ] **Requests go to the Messages API.** The tool is used at `/v1/messages` with the `computer` toolset or tool. Confirm that no deployment path routes the agent through Claude Managed Agents, where computer use is not available.
- [ ] **Opus 4.6, Opus 4.5 and Sonnet 4.6 send `computer-use-2025-11-24`.** They use the `computer_20251124` tool version, and the header belongs on every request.
- [ ] **Haiku 4.5 sends `computer-use-2025-01-24`.** Its tool version is `computer_20250124`. A single header constant shared by all four models is a bug.
- [ ] **Each model is paired with a platform that lists it.** Haiku 4.5 is listed everywhere. Opus 4.6, Opus 4.5 and Sonnet 4.6 are listed on the Claude API, Claude Models on Google Cloud (Anthropic managed and Google managed), Microsoft Foundry (hosted on Anthropic), Amazon Bedrock (bedrock-runtime) and Claude Platform on AWS. Remove any pairing of those three with Amazon Bedrock or Microsoft Foundry (hosted on Azure).
- [ ] **SDK calls use the beta namespace.** The header is passed through `betas` (`Betas` in C# and Go, `.addBeta()` in Java, `.add_beta()` in Rust).
- [ ] **Opus 4.5 has a replacement plan.** It is deprecated on Anthropic-operated platforms.
- [ ] **The product fact sheet states HIPAA status accurately.** The computer use tool is HIPAA eligible, and the applicable endpoint is `/v1/messages` with the `computer` toolset or tool.